A Retrieval Augmented Generation (RAG) pipeline for Claude needs a component that turns text chunks into vectors, keeps those vectors so they don't have to be regenerated, and finds the chunks that best match a question. In the September 2024 Claude Cookbook guide on Contextual Retrieval, one Python class covers all three needs: embedding generation goes through Voyage AI's embedding model, storage and caching go to disk, and similarity search relies on cosine similarity. That class is named `VectorDB`.